**`$/run` and `spend` in the status table**

`$/run` and `spend` are the cost figures in the status table of a `/claude-api hillclimb` loop on a Claude-powered app. Both are built from `cost_usd`, the cost of each `results.jsonl` row. If the full report viewer is on disk, it derives `cost_usd`. If not, the value is computed per row at reporting time from current model prices, with cache writes charged at 1.25× the input price. The state file `_state.json` can carry rates of its own:

```json
"prices": {"my-custom-model": {"in": 2.0, "out": 8.0}}
```